Ski-lift wait times are the whole business of a small resort-software firm, and its developer wants Claude to compute queue forecasts by actually running code. The firm reaches Claude through Microsoft Foundry (hosted on Anthropic), so the developer has started sketching a homemade sandbox in case the built-in one exists only on the Claude API.

The homemade sandbox isn't needed. The code execution tool, which runs Bash commands and file operations in a sandboxed container, is available through the Messages API for all models on four platforms: the Claude API, Claude Platform on AWS, Claude Models on Google Cloud (Anthropic managed) and Microsoft Foundry (hosted on Anthropic). The request's tools list includes:

```json
{"type": "code_execution_20250825", "name": "code_execution"}
```

One model-level limit applies: on Claude Haiku 4.5, programmatic tool calling and REPL state persistence aren't available, so the newer tool versions behave like `code_execution_20250825` there.